Starting a brand-new MCP tunnel for Claude Enterprise on a network with a forward proxy? Prepare the proxy first, then begin the Helm or Docker Compose setup. With none of the install's own files written so far, you skip the step that sets the proxy's address. Where the files exist, as with a running stack or a failed setup, the `HTTPS_PROXY` address goes in `docker-compose.yaml` for Docker Compose or `values.yaml` for Helm.